**What do I need before using EKS projected tokens with the Claude API?**

*I have an AWS workload with an IAM role, the AWS CLI, and Claude Console permissions to create service accounts, federation issuers and federation rules. Anything else?*

Two more things apply to this path. The projected-token option for Workload Identity Federation has an EKS pod read a Kubernetes service-account token from disk in place of calling AWS STS. It needs, first, an EKS cluster on which an IAM OIDC provider is enabled. Second, you need `kubectl` access to that cluster.

Both come on top of the general prerequisites you listed. With them in place, the cluster work is to find the cluster's OIDC issuer URL and project a token whose audience is `https://api.anthropic.com`.